An engineer finishing cleanup of a `limited` cloud sandbox might clear Claude keys from files, repositories and agent prompts and assume the stored credentials can stay. They can't be skipped. Once the six migration steps of the Claude Managed Agents beta are done, keys from the session's organization (which runs the session) and from its trusted organizations (whose credentials are allowed to work in its sandboxes) are still there. The separate job that moves their Claude API calls out also removes those keys, and it covers any that are held in a Managed Agents vault.